**Briefing: Tribe AI as an Anthropic partner and Claude customer**

*The company.* Anthropic's customer case study describes Tribe AI as a North American startup in the software industry. It builds AI products and agents for some of the world's largest companies in regulated industries such as financial services, healthcare, legal and insurance.

*The people interviewed.* The case study takes the form of a conversation about scaling Tribe AI on Claude. Its two speakers are Jaclyn Rice Nelson, co-founder and CEO, and Pooja Brown, CTO.

*The relationship with Anthropic.* Tribe holds two roles at once: it partners with Anthropic on customer engagements and it uses Claude as a customer. Nelson said that Anthropic was one of Tribe's early customers, and she summarized the history this way: "Tribe has gone from working for Anthropic, to working with Anthropic, to working with Anthropic's customers." Tribe's practice is to prove everything on itself first and then bring the proven patterns to the companies it serves.

*Growth expectations.* In the year of the case study, Tribe expected its enterprise business to grow sixfold and its team to grow fivefold. These were forecasts rather than completed results. The case study credited Claude with helping the company scale while keeping the speed of a much smaller team.

*Delivery time.* One headline figure concerned how long customers wait for a production agent, meaning an agent running in the customer's own environment. The case study put that at about one month, down from six.